**Two Bedrock modules in the `anthropic` Rust crate? How do I pick?**

Pick by where the model is served. Anthropic's Rust SDK, currently in beta, has two modules for Amazon Bedrock under `anthropic::platforms`: `bedrock_mantle` and `bedrock`. A model that is available only on `bedrock-runtime` requires the `bedrock` module, and Claude Opus 5.6 is one such model. A `bedrock_mantle` client is the wrong choice for it.

The naming can mislead, since `bedrock` is also the name of a Cargo feature: `cargo add anthropic --features bedrock` is the command you run before using `bedrock_mantle` too. Enabling that feature therefore doesn't settle the module question. Whichever module you choose, begin from its `Client::from_env()` or `ClientBuilder::from_env()` so the default AWS credentials are found.